**What the Approve Spend Limit Increase Request call changes**

The Claude API's Approve Spend Limit Increase Request endpoint, `POST /v1/organizations/spend_limit_increase_requests/{spend_limit_increase_request_id}/approve`, has two effects on a pending request. First, it writes a per-user spend limit for the requester, the member who submitted the request, set at the `amount` given in the body. Second, it transitions the request itself so that its `status` becomes `approved`. A spend limit is a cap on metered spend for one scope and period.